**Q: Our team keeps arguing about which Claude model is best for our extraction prompt, and everyone has a different opinion. Is there a way to settle this without launching a huge project?**

Build an eval, which is a test that models take. It has three parts: realistic inputs, the answer you expect for each input, and a way to grade what each model returns. Run your prompt through each candidate Claude model, grade the results, and you have a number to compare where you used to have competing opinions.

The project can be modest. Claude Academy's Introduction to Evals course makes the point that a useful eval can start small, and it considers 20 to 50 simple inputs with expected answers a great start.